After a hard month, Dana hesitated before looking back at her Claude activity. She had talked through a painful breakup between lesson-planning chats, and she did not want to see it as a headline or as a slice of a chart.

Claude's monthly recap, the Reflect page that summarizes the topics and timing of your use, treats such subjects with care. Recaps are designed not to lead with sensitive or distress-related topics, and not to itemize them with counts or percentages. Where appropriate, support resources appear alongside the recap.

The recap is available on Free, Pro, Max and Ultra plans when memory is on, and not on Team or Enterprise plans. On the web or Claude Desktop, Dana opens it from **Settings > Wellbeing** by selecting "View" under **Reflect** (**Settings > Reflect** in the older Settings layout).